# Worked Example: A Small-Firm Deal Lawyer Sets Up the Corporate-Legal Plugin

Suppose a lawyer at a small firm with no hierarchy runs `/corporate-legal:cold-start-interview`, the setup skill of the corporate-legal plugin in Anthropic's `anthropics/claude-for-legal` repository. She works only on deals and has no delegation-of-authority document.

At module selection she picks M&A alone. Her practice profile gets the M&A sections, the related skills become active, and the board, public company and entity management interviews are skipped entirely. Should board work arrive later, `/corporate-legal:cold-start-interview --module [name]` adds the module.

Part 1, the company profile, normally includes an escalation question: who signs off when a review turns up something that needs a more senior person, such as a novel diligence issue, a materiality threshold decision or a consent matter with director conflicts. A name, a role or "I decide myself" is an acceptable reply. That reply feeds the escalation routing of /diligence-issue-extraction, /material-contract-schedule, /written-consent and every other skill in the plugin.

Because she chose the solo / small firm setting, the skill tells Claude to skip or reframe internal chain questions. She is asked "when do you bring in outside counsel for a second opinion" where another user might hear "who approves above your authority." She names a senior colleague and an outside counsel firm. Claude writes the `**Escalation:**` line in `## Company profile` around those consultation triggers and records no internal approval levels.

Since she uploaded no delegation of authority, Claude closes Part 1 by offering to write the captured escalation and authority lines up as a standalone delegation-of-authority note that she can share and maintain.

In the M&A module that follows, the "deal lead" question still applies to her.